# Decision guide: before a revised quote goes back to the customer

These questions come from the rules that the `quote-build` skill in Anthropic's Claude for Manufacturing plugin sets for Claude when a quote is being revised.

**Has the drawing been revised?**
If so, the request is not a counter, meaning it is not a customer's negotiating reply on an unchanged part. A new drawing revision can change what every operation cuts. The job goes back to `rfq-to-quote` step 7, where it gets a new geometry estimate and a new Gate 3, and the hours are derived again. Reusing the old revision's hours is, according to the skill, the same error as pricing on a routing that has been superseded.

**Does the price request carry a scope change with it?**
The skill warns that this happens frequently, as when a customer names a lower price and adds that the first article is needed two weeks earlier. If it does, the two are separated. The scope change is priced as one and appears on its own line in the revision. Whether it counts as a concession or a new requirement is the estimator's decision. Folding it quietly into the price discussion would let margin vanish with no one able to say where it went.

**Has the estimator released this revision?**
If not, it stays unsent. Every revision passes through the gate, the estimator's release step, because it is as much a customer-facing document as the first quote. It is drafted, shown together with its diff, and then released by the estimator. The skill's wording is direct: "Nothing goes out because it is the second version of something already approved."